**Q: In the Canopy demo app, what is the coding agent told to write first?**

It starts with the API contract. The Canopy build plan, `prompts/canopy/BUILD_PLAN.md` in Anthropic's archived riv2025-long-horizon-coding-agent-demo repository, specifies a JIRA-like project management app for an autonomous agent to build. The plan hands the agent exact Zod schemas and tells it to produce them in `shared/src/schemas/` as its first coding step, called Phase 1. It spells out seven schema files: `common.ts`, `project.ts`, `issue.ts`, `sprint.ts`, `board.ts`, `comment.ts` and `search.ts`. Because both the React frontend and the Lambda backend import their types from the `shared/` package, the plan treats these schemas as the single source of truth for request and response types.